**`ttl_hours` during an IdP outage**

`ttl_hours` is the session lifetime on a Claude apps gateway, and it determines how long developers last when the identity provider (IdP) they sign in through goes down. Existing sessions work until `ttl_hours`, while new logins fail. A session refresh gets a try-again answer and succeeds once the IdP is back. If your IdP has frequent maintenance windows, set a longer `ttl_hours`.